`fallbacks: [['model' => 'claude-opus-4-8']]` is the named argument that sets the server-side refusal fallback for a Claude Fable 5.2 request in the Anthropic PHP SDK. Note the doubled brackets: the value is a list, and each entry in it is an array with a `'model'` key. The argument travels with `betas:` and is passed to the beta messages method of the Claude API client.

```php
$message = $client->beta->messages->create(
    model: 'claude-fable-5-2',
    maxTokens: 16000,
    fallbacks: [['model' => 'claude-opus-4-8']],
    betas: ['server-side-fallback-2026-07-01'],
    messages: [['role' => 'user', 'content' => 'Review this paragraph: ' . $draft]],
);
```